A script that never closes its Anthropic Python SDK client still has its HTTP connections closed, because the library does so when the client is garbage collected. To choose the moment yourself, tie the client's lifetime to a block of code with a context manager:

```python
from anthropic import Anthropic

with Anthropic() as client:
    message = client.messages.create(
        model="claude-opus-5-6",
        max_tokens=1024,
        messages=[{"role": "user", "content": "Hello, Claude"}],
    )

# HTTP client is automatically closed
```

Where the work doesn't fit inside one block, call `client.close()` manually after the final request.